**Weekly renewal day stays fixed in Claude**

The day and time at which a Claude account's weekly limits renew stay the same even after the user redeems an offer to restore usage partway through the week. For example, someone who refills the weekly usage limit early with a weekly reset still sees the normal weekly reset arrive on schedule. This holds for every limit reset, the usage-restoring offer that Anthropic gives from time to time to eligible plans.